**Checking and reconnecting MCP servers in Claude Desktop Code**

To see the live status of the MCP servers in a local Code session, and to Connect, Reconnect or Re-authenticate them, users got a dedicated view on 2026-08-27. It brought together servers coming from claude.ai connectors, from plugins, from `~/.claude.json` and from `.mcp.json`. In Claude Desktop v1.40609.0, this view was opened by entering the following in the local session:

```
/mcp
```